**Freshness checks in breakdown-to-next-report**

The breakdown-to-next-report skill in the Claude for Manufacturing plugin tells Claude to check the freshness of anything that comes from an export and to name the age of each data source in the output. It gives two reasons. A scheduled export that silently stopped is the normal failure in this chain. In addition, a diagnosis built on a stale sensor window or stale history reads exactly like one built on current data.